In Roberto Anderson's document-review app, users can upload PDFs and images, but the upload buttons are shown no matter which Claude model an administrator has picked. He has been maintaining a spreadsheet of which model handles what, and toggling buttons from it.

The Claude API's beta Get a Model endpoint, `GET /v1/models/{model_id}`, can replace the spreadsheet. In its example response, the `capabilities` object reports each feature with a `supported` boolean. The keys are `async_tools`, `batch`, `citations`, `code_execution`, `compaction`, `context_management`, `effort`, `image_input`, `pdf_input`, `server_tools`, `structured_outputs` and `thinking`. An excerpt looks like this:

```json
"image_input": {
  "supported": true
},
"pdf_input": {
  "supported": true
}
```

Roberto fetches the selected model and shows the PDF button when `capabilities.pdf_input.supported` is true, and the image button when `capabilities.image_input.supported` is true.